An engineer building an order assistant wants to copy a small sample agent's safeguards against unchecked writes and runaway token use. He asks how well those safeguards were tested.

The sample is the reference loop, `reference_loop/loop.py`, in the single agent loop kit (GitHub repository anthropics/single-agent-loop-kit). According to the README, four of its behaviors were changed after both real-model runs of the support-desk example and were checked offline only:

- A write gate is required when a tool writes.
- Subagent tokens count against the budget.
- A batch of tool calls is capped.
- An answer the verifier rejects twice is withheld.

The verifier is an optional part of the loop. Because these changes came after the two runs recorded in `examples/support-desk/example-run/`, those runs are no evidence for them.